**Someone edited one of our MCP servers. Does the Compliance API log that?**

It does. The activity feed at GET `/v1/compliance/activities` has an activity of type `mcp_server_updated`, returned as a McpServerUpdated object, whose meaning is that an MCP server's configuration was updated. Every such record includes `actor`, which tells you who or what made the change, along with `mcp_server_id` and `mcp_server_name` to identify the server. Five more fields are optional: `id`, `attestations` (an array of objects), `created_at`, `organization_id` and `organization_uuid`. To pull only these records, filter by type:

```
GET /v1/compliance/activities?activity_types[]=mcp_server_updated
```

Write your parser so that it tolerates any of the optional fields being missing.